**Dragging, pressing and releasing the left button**

Dragging from one point to another takes a single action in the computer toolset of the Claude beta Messages API. The cursor is clicked and dragged from `start_coordinate` to `coordinate`, and the action is called `left_click_drag`. Pressing and releasing also exist as separate actions. Holding the left button down where the cursor currently sits is the job of `left_mouse_down`, and letting go of that button is done with `left_mouse_up`.